**`Organization.Webhooks.List` (Anthropic Go SDK, beta)**

`client.Beta.Organization.Webhooks.List` lists organization webhook endpoints by calling GET /v1/organizations/webhooks. The beta method in the Anthropic Go SDK takes a context and an `anthropic.BetaOrganizationWebhookListParams` value. It returns `*pagination.Page[anthropic.BetaOrganizationWebhookEndpoint]`. The page type is `pagination.Page`, which differs from the `pagination.PageCursor` type returned by the list methods for telemetry destination workspaces and for project tag keys.

```go
client.Beta.Organization.Webhooks.List(
	ctx context.Context,
	params anthropic.BetaOrganizationWebhookListParams,
) (*pagination.Page[anthropic.BetaOrganizationWebhookEndpoint], error)
```